# How the self-hosted Agent Proxy gets its version

Claude Code's self-hosted Agent Proxy is versioned through the Claude Code installation that it runs with. Every Claude Code version pins exactly one proxy version and records that version's SHA-256 hash. When the pinned version isn't on the machine, Claude Code downloads it. When a copy's hash doesn't match the pinned hash, Claude Code refuses it. An administrator who wants a newer proxy therefore updates the proxy's Claude Code.

A new Claude Code on disk doesn't change the proxy that is already running. The proxy changes version only at a restart.

Updates go forward. The one reason to put the proxy on an older Claude Code version is to roll back an update, and it shouldn't be moved backward for any other purpose.

## The order of a fleet update

A deployment can have several copies of the proxy, plus runners whose sessions work through it. The proxies go first: update every copy, and start on the runners only afterward.

A runner is updated by replacement. Swap it for a runner that has the new Claude Code, then check that the replacement uses the proxy. Replacing a runner while it's running interrupts its sessions.

## Kubernetes and VMs

The mechanics depend on the platform. In Kubernetes, you roll out a new proxy image that contains the new Claude Code and wait for the rollout. On a VM, you update the Claude Code that belongs to the proxy's account, download the proxy version that it pins, and restart the service.